**Proving a sensitivity table is wired correctly**

One comparison shows whether a sensitivity table in a leveraged buyout model is hooked up properly: the IRR or MOIC in its center cell has to match the figure the model itself outputs. IRR is the internal rate of return, and MOIC is total proceeds over total investment. The test works because each axis is centered on the real assumption, so an entry multiple of 10.0x sits in the middle of 8.0x, 9.0x, 10.0x, 11.0x and 12.0x. Anthropic's lbo-model skill, in the model-builder plugin of its financial-services GitHub repository, requires this check.